`interleaved-thinking-2025-05-14` has to accompany a Claude Platform request when extended thinking (thinking type `"enabled"`, deprecated) should continue between tool calls. That behavior is called interleaving, and extended thinking offers no other way to get it. The beta has no role on models that reject `"enabled"`: their adaptive thinking interleaves with no beta, and sending it there changes nothing. Claude Opus 4.6 accepts `"enabled"` but also gets no effect from the beta.